**Questions and answers on "Building AI agents for financial services"**

*What is the document?*
It is an Anthropic article dated October 30, 2025, listed under the Claude Platform product. Its subject is the way financial institutions deploy autonomous AI systems to improve their operations while dealing with regulatory complexity and risk.

*How does it define an AI agent?*
An agent is an autonomous system that takes on long-running, context-heavy tasks and needs minimal, if any, intervention. Anthropic describes agents as replacing generative AI tools, which rely on constant human input and oversight.

*Why would that matter in finance?*
Financial data often sits in fragmented systems, which makes a customer's complete financial picture harder to see. Agents can pull in information from unrelated sources and work with several kinds of data, including transaction records, market data and regulatory documents.

*What evidence of value does it open with?*
Two examples are given. McKinsey research showed that institutions adopting AI agent workflows in fraud detection could generate productivity gains of two hundred to two thousand percent. Employees at Norges Bank Investment Management (NBIM) were saving hundreds of cumulative hours per week on analytical and operational tasks using Claude.

*What does it consider the hard part?*
For most organizations, Anthropic argues, adoption is not the real challenge. The difficulty lies in building systems that improve business outcomes while also navigating complex regulations, managing real-time risk and protecting customer assets.